# Design note: device-side credentials for Claude Desktop on 3P

Some ways of connecting Claude Desktop on 3P to Google Cloud's Agent Platform (formerly Vertex AI) require something on every device. This note compares the two configuration keys involved.

## `inferenceVertexCredentialsFile`: point at a file

The basic form is a service-account key. An administrator creates a service account in the Google Cloud project, grants it the Vertex AI User role, downloads its JSON key, and pushes the file to a fixed path on each device with device-management tooling. The configuration key is then set to that path.

A service-account key is only one of the accepted files. Any Application Default Credentials JSON format works, so an environment that already produces one of these can use its path instead:

- an `authorized_user` file, created by `gcloud auth application-default login`
- an `external_account` file, a Workforce Identity Federation configuration

The `external_account` form has two constraints. Its `credential_source` must be of type `file` or `url`, since `executable` sources are not supported. The identity provider's token must also be obtained and written to the configured location by separate tooling on the device, because Claude Desktop does not do this.

## `inferenceCredentialHelper`: point at a program

A credential helper suits an organization whose tooling already obtains a bearer token that Agent Platform accepts. The helper is an executable that has to be on each device. It prints a token, and Claude Desktop sends that token as the bearer token on every inference request. Whether Cloud Audit Logs shows individual users depends on what the helper obtains.